Before looking at either skill or either transcript, an analysis of a blind comparison first establishes which side won (A or B), the comparator's reasoning, any scores it gave, and which qualities of the winning output it valued. All of this comes from the blind comparator's output, found at `comparison_result_path`. Reading it is step 1 of the process followed by the skill-creator plugin's Post-hoc Analyzer agent.